**What does the MCP File Uploads Working Group actually do?**

It defines how Model Context Protocol (MCP) tools and elicitation requests declare that an input is a file. Elicitation requests are the ones in which a server asks the user for input. Once a file input is declared, the host application can show a native file picker and pass the content of the file the user selected to the server. The group therefore covers two places where a server might need a file: a tool's inputs and an elicitation request. Its design is anchored on SEP-2356, "Declarative file inputs", which the group's charter, last changed 2026-10-21, lists as a draft.